**Does `forceRemoteSettingsRefresh` protect self-hosted sessions on Bedrock or Agent Platform?**

*Our self-hosted sessions send model requests to Bedrock. We set `forceRemoteSettingsRefresh` to `true`, so none of them can start without our server-managed settings, correct?*

No. In Claude Code self-hosted environments, a public beta for Team and Enterprise plans, sessions that send model requests to Bedrock or Agent Platform don't fetch server-managed settings at all. `forceRemoteSettingsRefresh` only blocks a session whose fetch of those settings fails, so with no fetch there is nothing to block, and these sessions start whether or not the key is set.

To enforce rules on them, write the rules into the `managed-settings.json` in your runner image, which sessions read from the standard system path.